For Claude Managed Agents, Amazon Bedrock supports fewer AWS regions than it does for Claude's Messages API. In the Americas, the regions are `us-east-1`, `us-east-2`, `us-west-2`, `ca-central-1`, and `sa-east-1`. In Europe, they are `eu-central-1`, `eu-north-1`, `eu-west-1`, and `eu-west-2`. In Asia Pacific, they are `ap-northeast-1`, `ap-northeast-2`, `ap-south-1`, `ap-southeast-1`, and `ap-southeast-2`. The total is 14.